# Design note: a retry worker for fallback credit tokens

**Context.** Our service retries refused Claude API requests on another model. With the fallback credit beta (`fallback-credit-2026-07-01`), a refusal can return a token that spares the retry from paying to cache the conversation twice.

**The worker tracks expiry itself.** No endpoint reads or revokes a token, and outside message threads the API stores nothing about one. We record the refusal time and treat the token as dead 5 minutes later. We also strip the token field before token counting, which rejects it.

**Jobs keep their origin.** A token works only for the organization and workspace that got the refusal, so each job runs from there. Otherwise the result is a 400 or a reason such as `wrong_organization` or `wrong_workspace`. These two and `wrong_platform` all mean the job was routed away from where the token was issued. `invalid_target_model` means the chosen model isn't a permitted fallback for that refusal, so the worker switches to a permitted one.

**Mode depends on the queue.** Background jobs use `strict`: a failed token check is an unbilled 400, and unavailable redemption is a 529. Interactive jobs use `best_effort`, which serves both cases at the normal price.

**Ordinary tokens can be resent.** They allow unlimited uses within their lifetime. When `usage.fallback_credit` reports `temporarily_unavailable`, the token couldn't be checked, and sending the identical request again can redeem it.

**Thread tokens get one attempt.** A refusal in a message thread returns a single-use token, and a timeout can spend it without any signal. The worker never uses a continue request for it, because that can't redeem. It sends the full conversation with the current `system` and `tools`, either creating a thread or using none.